A clinical researcher who studies kidney disease has heard colleagues talk about AI tools but has never used one for work. He assumes that any training on the subject is aimed at programmers and that he would be lost by the second lesson.

Claude Academy offers a course meant for someone in his position: "AI Fluency for Scientists," currently in beta. Its audience is working scientists in the life sciences, and it names three kinds: bench, computational and clinical. No AI experience is needed to start. The opening part, "Lay the groundwork," has learners plan how they will collaborate with an AI and decide what data they feel comfortable sharing before they hand over any work. His bench-based collaborators and the group's computational biologist belong to the intended audience as well.